**Which consents carry a purchase agreement deadline**

Only a consent named in the purchase agreement's Required Consents schedule gets a `pa_deadline`, and it is flagged with `required_consent: true`. Required and desired consents are stored apart:

```yaml
required_consents: []
desired_consents: []
```

A consent's status is one of `not_started`, `outreach_sent`, `in_negotiation`, `obtained`, `waived` or `refused`. These conventions govern the post-closing tracker maintained by `integration-management`, a skill in the corporate-legal plugin of Anthropic's claude-for-legal repository.